**How to prepare a variant manifest without CAD**

The claude-for-manufacturing plugin (GitHub repository anthropics/claude-plugins-official) lets a person write a variant manifest by hand and give it to the `trade-study-report` skill. The manifest is a flat table of design variants, normally emitted by `design-space-explore`.

1. **Fill in the required header fields.** These are `contract_version`, `site`, `study_ref`, `parameters_varied` and `variant_count_confirmed`.

2. **Leave `base_model` and `cad_backend` null.** With both null, `trade-study-report` accepts the file as a valid hand-authored manifest and makes no comment about it. The `cad_backend` field exists for CAD-generated studies, where Fusion is at present the only implementation behind the adapter interface. The contract retains the field despite having one backend, so a future CAD connector can be added as another enum value without redesigning anything.

3. **Write one row per variant.** The `status` value `hand_authored` is available, and `status_detail` is required whenever the status is not `generated`.

4. **Give every row a `source_ref`.** A row that lacks it is blocked, because each score must cite where its value came from.

5. **Add `analysis_results` only where analysis exists.** The field is optional, and its coverage shapes the report. With results absent from all rows, `trade-study-report` scores the options on judgment and labels the study judgment-based. With results on some rows and not others, it reports the gap option by option and never imputes a score for the ones left unanalyzed.